**Q: What's the `passthrough` value for, and what is the field called outside Python? Context: EFS on Google Cloud.**

Use it when an end customer buys API access from your platform. For Enterprise Frontier Safeguards (EFS, in beta) on Claude Models on Google Cloud (Google managed), you create that customer's user profile with `access_type` set to `passthrough`. In the Python SDK:

```python
client = anthropic.Anthropic()

profile = client.beta.user_profiles.create(
    name="Example Co",
    access_type="passthrough",
    policy_attestations={
        "efs_edc_20261119": {
            "type": "list",
            "eligibility_list_id": "elst_011CZkZEw1jJdr7oATSiWoB2",
        },
    },
    workspace_id="wrkspc_01JwQvzr7rXLA5AGx3HKfFUJ",
    betas=["platform-efs-attestation-2026-11-05"],
)
```

Substitute your own eligibility list ID and default workspace ID. The Java and PHP SDKs name the field `accessType`, and the C# and Go SDKs name it `AccessType`. The value is `passthrough` in each.